A supervising attorney reviewing a junior's first-pass memo notices that several borderline issues were flagged rather than dropped. She asks why the tool behind it leans toward raising too much.

The infringement-triage skill, in the ip-legal plugin of Anthropic's claude-for-legal repository, leans that way by design. It treats under-calling a conflict as a one-way door, a mistake that cannot be walked back. Its examples are a cease-and-desist not sent while a mark goes generic in the market, a claim not chased until the statute of limitations runs, and a copied copyrighted work kept on the site.

Over-calling, by contrast, is a two-way door, because the attorney can narrow the list afterward. The instruction to Claude is "Stay on the two-way door side." Trimming the weaker flags is the reviewing attorney's job.